A contractor who builds tools for a chain of climbing gyms keeps one shared function that attaches headers to outgoing calls. It currently adds only the bearer token, and he wonders whether that is enough for managing the gym's MCP server connection on Claude Platform.

It is not enough. The Tunnels API at `/v1/tunnels`, which manages MCP tunnels (in research preview), requires three headers on every request:

```http
Authorization: Bearer <token>
anthropic-version: 2026-10-21
anthropic-beta: mcp-tunnels-2026-06-22
```

The token is exchanged through Workload Identity Federation (WIF) and carries the `workspace:manage_tunnels` scope; an Admin API key is not accepted. His function should set all three values for each tunnel call.

If another client of his runs a tunnel in Claude Enterprise, the function does not carry over. This token and these headers are for Claude Platform, and a Claude Enterprise tunnel has its own tunnel credentials.